**Calculated values in the earnings-preview-single appendix**

The earnings-preview-single skill, part of the partner-built S&P Global plugin in Anthropic's financial-services GitHub repository, produces an HTML earnings preview with an appendix that documents every claim. For calculated values such as margins, growth rates, P/E, returns and y/y changes, the appendix row must show the full formula. Each component is an `<a href="#ref-N">` link to the appendix row holding that raw data point, and plain-text numbers are not allowed. The skill gives this example:

```html
Gross Margin = <a href='#ref-5'>Gross Profit $37.2B</a> / <a href='#ref-1'>Revenue $152.3B</a> = 24.4%. Source: S&P Capital IQ (calculated)
```